Paraphrase recall and amendment-chain resolution are the two adversarial corpora on which the authors of the contracts skill in Anthropic's Claude for Healthcare plugin measure every candidate extraction model. The first holds what a keyword reader misses: facts written as "carrying charge" instead of "late fee", defined-term indirection and negation traps. The second checks whether the answer asserts a superseded term as current. Each model faces the same rubric, the same corpora and verified answer keys.